Consider `max_tokens` of 8000 paired with a thinking budget of 12000 tokens on Claude Sonnet 4.6. In plain manual extended thinking on the Claude API, that pairing breaks the rule that `budget_tokens` stays below `max_tokens`. It becomes allowed once the model thinks between tool calls, since the 12000 tokens then cover all thinking blocks across one assistant turn, meaning an entire tool-use loop. The feature that lifts the rule is interleaved thinking, which manual mode enables with the `interleaved-thinking-2025-05-14` beta header. That header is deprecated on Claude Sonnet 4.6.